**We're getting a 403 when listing a Claude Tag Bundle's targets. I've been treating 403 as one failure case in our error handling. Is there more than one reason it can come back?**

Yes. The beta List Bundle Targets endpoint of the Claude API, `GET /v1/organizations/claude_tag/bundles/{bundle_id}/targets`, has four specific error codes, and every one of them uses HTTP status 403:

- `api_key_scope_missing`
- `claude_tag_writes_not_enabled`
- `compliance_configuration_restricted`
- `organization_level_scoped_api_key_required`

Since the status is identical across the four, it can't tell you which one occurred. Read `error.details.error_code` in the response body to find out, and branch your handling on that value. The endpoint can additionally return the Claude API's general HTTP errors.